"One page on how the business has performed and where it's heading," a private equity principal tells an associate. The associate has a spreadsheet model and needs to decide what to pull from it.

The pitch-deck skill of the Pitch Agent plugin, published in Anthropic's anthropics/financial-services GitHub repository, lists the usual contents in its content mapping reference, `slide-templates.md`. A financial summary slide typically holds key metric callouts for headline figures, a historical financials table of actuals, a projected financials table of estimates, and growth rates and margins. Trend charts are optional.

The key metrics it names are Revenue, Growth %, Margins and EBITDA (earnings before interest, taxes, depreciation and amortization). The associate therefore needs actuals for recent years and estimates for future years. The reference describes these as typical contents, so the firm's own template structure takes priority wherever it differs.